`token`, `expiresAt` and `sessionName` make up the output of the token contract in the Video SDK Token Contract Test Spec, a reference file of the partner-built Zoom plugin for Claude. All three are required. `token` holds a short-lived Video SDK JWT (JSON Web Token). `expiresAt` gives the expiration as an absolute timestamp. `sessionName` echoes back the identifier of the session that the client is joining.